Seeing how a key has been used, rotating it, and ending Anthropic's access to it are all open to an organization whose own key encrypts certain stored Claude data. The organization can do these things because it never gives up control of the key, which it created in its own cloud key service. Keys handled this way are customer-managed encryption keys (CMEK), and Anthropic uses them for certain data at rest.